**How a refactor turns one query into many**

When a refactor moves a batched database query inside a loop, a request that used to issue a single query starts issuing one for every item, and p99 (99th-percentile) latency suffers. This is the N+1 query pattern. A worked fictional case dated 2026-02-11 follows that sequence on a mock e-commerce stack: a batched query on `cart_items` ended up inside a per-cart loop through the refactoring commit 5d0c7aa. That case is the sample incident record INC-2101, part of the "Ship Your First Managed Agent" workshop in Anthropic's anthropics/cwc-workshops repository.